To see what kind of written analysis a chief of staff agent built on the Claude Agent SDK produces, readers of the anthropics/claude-cookbooks repository can open a sample report about a fictional company, TechStart Inc, deciding whether to hire three senior backend engineers. Every number in that report is illustrative sample data. The file sits in the example's output folder under the path `claude_agent_sdk/chief_of_staff_agent/output_reports/hiring_decision.md`.